**`slack_channel_id` and `slack_workspace_id` inside `sources`**

`slack_channel_id` and `slack_workspace_id` identify the exact object that supplied a setting in a Claude Tag channel's `sources`. An entry of type `slack_channel` carries the first, and an entry of type `slack_workspace` carries the second. `instructions` differs in shape: it is a list, since text from every level is joined. The Claude Tag API is in beta, for Claude Enterprise organizations only.

```json
"enabled": {
  "type": "slack_workspace",
  "slack_workspace_id": "slws_011CZkZnWa7xPc3uJfZe5LgT"
},
"instructions": [{ "type": "slack_default" }]
```